**Telling whether a browsing task is finished**

Two outcomes are possible after your application gives `claude-opus-5-6` the screenshots, page text, tab state, or accessibility trees that it asked for. More `tool_use` blocks mean the work is still going, so run those browser actions and send back their results again. A text reply to the user, with no further calls, means the task is done. This choice between continuing and answering is the final step in the agent loop of the Claude API's browser use tool.